`content_type: "application/pdf"` labels a PDF in an upload to the Claude Files API from the Anthropic Ruby SDK. It is passed to `Anthropic::FilePart.new` beside a `Pathname` for the file on disk, and the resulting part is the `file:` argument of `client.files.upload`. Load `require "pathname"` beforehand. The call needs no beta header on SDK 1.64.0 or later.

```ruby
require "pathname"

file = client.files.upload(
  file: Anthropic::FilePart.new(Pathname("report.pdf"), content_type: "application/pdf")
)
```

A plain `String` in place of the `Pathname` would be uploaded as contents, not opened as a path.